# Case study: trimming history on Claude Haiku 5.5 without adaptive thinking

A support bot runs on Claude Haiku 5.5 with a thinking setting other than `{"type": "adaptive"}`. When conversations grow long, it cuts the oldest messages and resends the rest, thinking blocks included.

**The problem.** Models with preserved thinking run a prefix check that ties each thinking block to the conversation preceding it. Wherever that check runs, thinking in turns that follow a cut fails it. Two alternatives would fail the same way: summarizing in the background with the bot's own code and keeping the turns Claude produced meanwhile, and pausing after compaction at a token threshold in order to keep turns.

**The first fix considered.** Sending `thinking.block_binding.prefix_mismatch_behavior: "drop_block"` (beta header `thinking-binding-controls-2026-08-01`) on every request that includes the affected turns is one standard remedy. On Claude Haiku 5.5 and Claude Sonnet 5.5, however, `block_binding` works only with adaptive thinking. With another setting, either every condition for kept thinking has to hold or the blocks have to be removed.

**The fix adopted.** The bot filters each kept assistant turn in Python, where `content` is that turn's list of blocks:

```python
content = [b for b in content if b.type not in ("thinking", "redacted_thinking")]
```

All other blocks stay. As with `"drop_block"`, Claude Haiku 5.5 now reads those turns without their thinking, so the team watches for higher output token counts.

**An alternative with no kept turns.** For conversations that reach a natural break, the bot writes a summary, appends the next instruction, and sends both as one user message with nothing else. That request carries no earlier thinking that could fail, and the thinking that follows is valid.